Instruction following is the Agent Skills evaluation dimension that measures whether Claude carries out a Skill's instructions accurately. Skipped validation steps and use of the wrong libraries are example failures. Output quality is the dimension that measures whether the Skill produces correct, useful results, and a generated report with formatting errors or missing data is an example failure. Enterprises should set an approval gate for each before deploying a Skill.